**Pull request description: certificate tooling for two Claude Enterprise MCP tunnels**

**Purpose.** Our Claude Enterprise organization runs a staging MCP tunnel and a production MCP tunnel. This change adds a tool that calls Anthropic's tunnel certificate API with a setup token. The setup component of the tunnel stack uses the same API when it adds its certificate authority (CA) to a tunnel.

**Beta header.** The API is in beta, and calls made from our own code with a setup token must carry this header, so the tool attaches it to every request:

```
anthropic-beta: mcp-tunnels-2026-06-22
```

**Decisions for reviewers to check**

- *One token input per tunnel.* A setup token works for a single tunnel, as does a connect token (the credential that a tunnel client uses to connect). The staging token is useless against production, so the tool takes the token alongside the tunnel that it belongs to.
- *A person supplies the token.* An Owner or Primary Owner creates tokens in claude.ai and chooses their lifetimes. The runbook begins with a request to one of them.
- *No token in long-term configuration.* A setup token lasts only 1 or 7 days. It grants the power to add, view, and revoke the tunnel's CAs, and a running install has no need for it.
- *A closing reminder.* On exit, the tool tells the operator to ask an Owner to revoke the token. Waiting for expiry is not enough for housekeeping, since a token counts toward the tunnel's maximum of 20 setup tokens until someone revokes it.

**Out of scope.** A deployment that uses its own certificates needs no setup token, so this change doesn't cover that case.